Small organizations routinely lose bids by a margin they could have covered by moving their effort around, according to a drafting reference in Anthropic's Small Business plugin. The pattern it describes is spending care on whichever proposal section is most interesting to write instead of whichever carries the most points. Because a solicitation's evaluation criteria amount to the scoring rubric in published form, the plugin's grant-rfp-writer skill has Claude follow them as instruction and distribute writing effort according to the point values.